**Heavy use by a few people, or broad adoption?**

Forty Markdown artifacts in one day could come from one enthusiast or from twenty colleagues. Amara, who leads training at an engineering firm, needs to know which before she plans the next Claude workshop.

The Claude API's Get Artifact Activity endpoint (`GET /v1/organizations/analytics/artifacts`, with a `read:analytics` key) answers this in its `data` array. Each row is a bucket identified by `artifact_type` and `is_shared`. Within it, `artifacts_created_count` is the number of artifacts created on the requested day, `distinct_user_count` is the number of distinct users who created them, and `published_artifacts_created_count` counts those that have been published. An illustrative row:

```json
{
  "artifact_type": "text/markdown",
  "artifacts_created_count": 40,
  "distinct_user_count": 3,
  "is_shared": true,
  "published_artifacts_created_count": 5
}
```

Here three people created all forty artifacts.